To finish and verify server setup for beta workload authorization grants (WAG), which get an OAuth token per agent in self-hosted Claude Managed Agents, restart your servers and read every server's log. Confirm that it shows the hosts that you put in `mcp.allowed_hostnames`. Then look for two messages, `cma-server listening` and `workload authorization grants are signed`.